**`--dangerously-load-development-channels`**

`--dangerously-load-development-channels` is the Claude Code flag for building and testing custom channels, which are MCP servers that push events into a session. While channels are in research preview, a channel registers only if it is on the approved allowlist, and custom channels are not. After a confirmation prompt, the flag bypasses the allowlist for the specific entries named with it:

```bash
claude --dangerously-load-development-channels server:webhook
```

The allowlist is all that it skips. The `channelsEnabled` organization policy stays in force. Don't use the flag to run channels from untrusted sources.